`mcp_server_url` is the field on a Claude Managed Agents vault credential that names the MCP server the credential is for. According to the launch-your-agent skill's troubleshooting list, vault MCP authentication fails when this field doesn't point at the same server as the agent's `mcp_servers[].url`. A different path, subdomain or non-default port breaks the match. Case and a trailing slash are ignored. An MCP bearer credential from the skill shows the field:

```json
{"display_name":"Linear key","auth":{"type":"static_bearer","mcp_server_url":"https://mcp.linear.app/mcp","token":"..."}}
```